**Q: Our old approach injected a reminder, then spliced it out of the history on the following request. With `clear_at`, why is leaving it in better for caching?**

Splicing rewrites an earlier part of the conversation. With turn-scoped system messages, no rewrite is necessary. In the Claude Messages API beta (header `mid-conversation-system-clear-at-2026-08-21`), a `role: "system"` message with `clear_at: "next_user_message"` stops reaching the model once a later user message exists, yet it stays in `messages` at no token cost.

Since you only ever append, earlier messages don't change, and the prompt cache keeps matching from one request to the next. Caching must still be switched on with `cache_control`. Put an explicit breakpoint on the last block of the user turn before the reminder, never on the turn-scoped message's own blocks.